# Questions and answers: refund eligibility for paid Claude plans

**Can any payment for a paid Claude plan be refunded on request?**
No. All payments are non-refundable unless Anthropic's Consumer Terms of Service expressly provide otherwise, the law requires a refund, or the case involves fraud.

**I live in the United Kingdom and subscribed ten days ago. Do I have an option?**
You may. Customers in the United Kingdom (UK) and the European Economic Area (EEA) may receive a refund within 14 days of purchase, and the option may appear in Settings. The amount is prorated according to your use.

**I bought usage credits. Do I get that money back if I cancel?**
Cancelling the subscription doesn't make a usage credit purchase refundable, and deleting the account doesn't either. The exceptions are fraud and places where local law gives you a refund right for unused credits. If one of them applies, open the support messenger through "Help" and "Get help" in your Claude account and choose "Claude Refund Request." Separately, some account changes, such as an in-place upgrade to a Team plan, refund unused credits bought directly from Anthropic.

**Can I get a refund from Claude's Support team while my bank is disputing the charge?**
Not while the dispute is pending. The disputed funds are pulled back immediately, which leaves Support unable to process a refund. Either continue with your bank until the dispute is resolved, or withdraw the dispute so that Anthropic can process the refund.